The orchestrator strategy (a frontier Claude model delegating bulk work to lower-cost workers) came out ahead on routine work with a long cost tail, but that result has a limit. Anthropic's measurement, on an easy slice of BrowseComp with earlier models, includes only problems that the delegated configuration got right in every run. A team with this kind of workload should therefore measure it first, checking accuracy as well as cost, before adopting the strategy.